**Where can I see total Claude Enterprise spend?**

*I need our quarterly total and a breakdown by model. Where?*

Open the Analytics dashboard in your Claude Enterprise account. It shows your organization's usage and spend, including total spend and spend by model, for the month, quarter, or year. Look at the quarter and you have both figures you asked for.

This view tells you where you stand today and which models your spend sits in. For detail by product, export the spend report, a CSV available from the same dashboard. The Owner and Primary Owner roles can access all analytics.